Pattern 1 of `system-prompt-design.md`, the analysis agent template in Anthropic's plugin-dev toolkit for Claude Code plugins, lists four quality standards for an agent that analyzes code, PRs or documentation. They cover where a finding is located, how serious it is, how usable the advice is, and whether the report is balanced.

```markdown
**Quality Standards:**
- Every finding includes file:line reference
- Issues categorized by severity (critical/major/minor)
- Recommendations are specific and actionable
- Positive observations included for balance
```